Five names appear with both a `create_` and a `delete_` prefix in one Claude marketplace plugin's tool list: `site`, `privacy_cookie_policy`, `terms_conditions`, `cookie_solution` and `site_pcp_service`. Written in full, the ten tools are:

```
create_cookie_solution
create_privacy_cookie_policy
create_site
create_site_pcp_service
create_terms_conditions
delete_cookie_solution
delete_privacy_cookie_policy
delete_site
delete_site_pcp_service
delete_terms_conditions
```

All ten belong to "iubenda: Privacy policy & cookie banner", the iubenda plugin that handles a website's privacy compliance through requests to Claude.